**How fast does revoking `ANTHROPIC_ENVIRONMENT_KEY` kick in?**

*Self-hosted Managed Agents worker. If I revoke its key, how long does the old one keep working?*

It stops working on the worker's next call. In Claude Managed Agents (beta), Anthropic checks for revocation on every request, so the first request that a worker makes after you revoke the key is already subject to the revocation. `ANTHROPIC_ENVIRONMENT_KEY` is the environment service key, the credential that authorizes a self-hosted worker to poll its environment's work queue and send results back to sessions. Your own worker is affected as well if it still holds the revoked key, so generate the replacement straight away and keep it in a secrets manager.